**New here. We run Claude through Google Cloud (Anthropic managed), and a sister team uses Claude Platform on AWS. How does each of us open the Verification Portal?**

Both teams go through the Claude Console, entering from their own cloud. On Claude Models on Google Cloud (Anthropic managed), open the Claude Console from Google Cloud. On Claude Platform on AWS, sign in to the Claude Console from AWS with the **Admin** role.

From there the step is identical: go to the Grants or Programs page at https://platform.claude.com/settings/grants and click **Open Verification Portal**. The Platform Zero Data Retention terms are under **Programs** in the portal, where an admin of the organization that creates your user profiles accepts them.